**Q: Which corner of the model × effort grid does the Claude cost search begin in, and why that one?**

The top-left: the highest cost-plausible new-generation tier at low effort, with tiers as rows by capability and effort rising from left to right. Only from there is the staircase walk unambiguous. A pass against your quality floor prunes in one direction and sends you down a tier; a fail prunes in the other and sends you right, to more effort. Starting bottom-left, with the smallest model at low effort, breaks this. A fail there leaves two uphill moves, a stronger tier or more effort, and you cannot choose between them without probing both.